**Q: Main features of the Vercel plugin for Claude Code?**

The plugin's listing in the Claude plugin marketplace names three key features. The first is one-command production deployments, so a single command sends the application to production on Vercel. The second is live log streaming, which uses the `--follow` flag and is meant for real-time debugging, letting you watch log output as it happens. The third is streamlined project setup, which includes environment variable management. Beyond those three, the listing says the plugin handles Vercel CLI authentication and project linking automatically, where the CLI is Vercel's command-line interface.